A records-archiving product syncs a customer's claude.ai chats every night. One morning its logs show a chat with a blank title whose messages contain nothing, and the sync has overwritten a good archived copy with that empty shell.

The user deleted that chat in claude.ai. Deletion removes the message content, attached files, tool-generated files, and artifacts, with some documented exceptions for content that remains after a delete. The Compliance API, available to Claude Enterprise organizations, still lists such a chat. It populates `deleted_at`, leaves `name` empty, and returns the messages without their content.

The sync should check `deleted_at` on every chat in the List chats response (`GET /v1/compliance/apps/chats`). A live chat shows `"deleted_at": null`. When the field is populated, no content is left to fetch, so the product should record the chat as deleted instead of handling it as an update.